**Q: Files in `.claude/commands/` only run when I type the slash command myself, right? That's how I've always treated them in Claude Code.**

That's out of date. Claude Code has merged custom commands into skills, the `SKILL.md` instruction files that Claude can use when they're relevant. Your existing `.claude/commands/` files keep working, but Claude can invoke them without you typing the command.

If you have a command that Claude shouldn't start on its own, edit the command file and add this line to its frontmatter:

```yaml
disable-model-invocation: true
```

With that line in place, Claude stops invoking the command by itself. The file can stay in `.claude/commands/`, since this change doesn't require converting it to a skill.